**Actions on the `/workspaces` routes of a telemetry destination**

`ListAccountTelemetryDestinationWorkspaces`, `AddTelemetryDestinationWorkspace` and `RemoveTelemetryDestinationWorkspace` cover a destination's workspace routes on Claude Platform on AWS, listed here in that order:

```text
GET    /v1/organizations/telemetry_destinations/{id}/workspaces
POST   /v1/organizations/telemetry_destinations/{id}/workspaces/{workspace_id}
DELETE /v1/organizations/telemetry_destinations/{id}/workspaces/{workspace_id}
```

The List action is account-scoped and needs `Resource: "*"`. Add and Remove apply to the workspace given in the route, and only on a destination whose **Workspaces** option is **Selected**.